# Decision guide: does 1Password for Claude fit your task?

1Password for Claude is meant for browser tasks that Claude can only finish after signing in. It draws on logins stored in 1Password, and because 1Password fills them directly on the page, your password and one-time code are never visible to Claude. Four questions settle whether it fits.

**1. Do your plans and platform qualify?**
The feature is in beta. It requires a paid Claude plan (Pro, Max, Ultra, Team, or Enterprise), Claude Desktop on macOS, and Claude in Chrome. 1Password customers on individual, family, and business plans can use it.

**2. Are you in a Team or Enterprise organization?**
If so, it is off by default, and an Owner has to enable it first.

**3. Which kind of 1Password item does the task need?**

| Item type | Supported |
|---|---|
| Login | Yes |
| One-time code (TOTP) | Yes |
| Credit card | No |
| Identity | No |
| Other item types | No |

A task that signs in with a password and a TOTP code is covered. Filling a payment form from a card saved in 1Password is not.

**4. How sensitive is the account?**
The integration reduces credential exposure, yet browser-based AI still carries risk. Read "Use Claude in Chrome safely" in the Claude Help Center before working with sensitive accounts. Whatever the account, check every approval prompt so that you know which credential Claude is requesting before it is used.